Roughly one correct answer in four, 26.7% on average, is what Claude Sonnet 5 managed when a 1,862-row CSV sat in its context and it faced 25 aggregate questions under exact-match grading. The three runs on August 19, 2026, scored 6, 7, and 7. Thinking was disabled, because the in-context setup cannot complete at the default; output was capped at 4,000 tokens and prompt caching was off. The other configuration in this Anthropic test uploads the CSV through the Files API and uses the `code_execution_20260120` tool.